`claude-haiku-5-5` was added to the Anthropic TypeScript SDK in version 0.132.0 on 2026-10-07, in the same change that brought typed tool calls for the computer and browser toolsets. The models `claude-fable-5-2` and `claude-mythos-5-2` came about a month later: the SDK added both of them in version 1.7.0, released on 2026-11-09.